Test fixtures are the last thing missing from Mateo's pull request. He's adding a Claude Enterprise panel to a coworking chain's operations console and needs realistic samples for chat retention, redaction, and permitted network ranges.

The panel reads the Compliance API's effective organization settings endpoint, `GET /v1/compliance/organizations/{org_uuid}/settings`. Three rows of its `settings` array can look like this:

```json
[
  {"name": "data_retention_periods", "type": "data_retention",
   "value": {"chat": {"type": "fixed", "timescale": "day", "duration": 90}}},
  {"name": "content_redaction_enabled", "type": "boolean", "value": true},
  {"name": "ip_allowlist_ip_ranges", "type": "string_list",
   "value": ["10.0.0.0/8", "203.0.113.0/24"]}
]
```

The first row describes a fixed 90-day retention for chats, with the number nested under `chat` and its unit in `timescale`. Redaction is a plain boolean, and the IP ranges are a list of strings. These are only some of the possible rows, and an organization omits settings its administrators can't change, so Mateo adds a fixture without them too.